Sign in with Claude (beta) gives a developer three benefits. The first is user acquisition: people sign up from inside Claude when they add a connector that has a Verified listing. The second is lower drop-off at sign-up, because new users register with their Claude account instead of creating a separate login. The third is one login everywhere, since the same account works from the developer's connector and from the developer's app or website.